A genomics pipeline has its agent run several scripts at once. A small summary script is suddenly ended with an error, while a much larger script that holds a huge table keeps going.

With async tools in Claude Managed Agents (beta), the server limits the memory that a thread's open scripts use together. Each script, its data and its open calls count toward that shared limit. Past it, the server ends one or more scripts and closes their open calls, and the agent gets an error. The script that ends might not be the one that passed the limit, which explains the lost summary.

The same workload can also pass one day and fail the next, because the limit can be lower while other threads or sessions use a lot of memory. The developer should look at all the thread's open scripts together.